Deleting a transcript is the developer's action in Claude Managed Agents (beta); until that happens, the transcript is kept. Sessions, the resources whose sandboxes hold mounted files, are stateful in this way. As a result the feature is not eligible for zero data retention (ZDR). The sole exception applies to self-hosted Managed Agents, and only under Legacy ZDR.